`display: "summarized"` is the setting that makes Claude Haiku 5.5 return summaries of its thinking. It has to be requested, because this model omits thinking text by default. Adaptive thinking is itself on by default for Claude Haiku 5.5, so the model can be thinking even when a Claude API response carries no thinking text.

```
display: "summarized"
```